Wanting a clean slate, event planner Idris selects "Delete data" in Claude Duet. Later he finds his venue and catering accounts still listed, and Claude now asks permission for sites it used to enter on its own.

Both results come from how saved logins work. This beta feature, rolling out gradually on Pro, Max, and Ultra plans in the US, stores website usernames and passwords so Claude can sign in for him, and Claude and Claude Duet share one set of them. "Delete data" in Claude Duet leaves the logins in place. What it does is turn off "Always allow," the mode in which Claude can sign in without asking, for all of them, so Claude asks before using them again. To delete a login for good, Idris goes to Settings > Capabilities > Saved logins, selects it, and chooses "Remove," which can't be undone.